**Lab session: a log-analysis run on Claude Managed Agents, written in Go**

Prerequisites are a client from `anthropic.NewClient()`, an existing `agent` with a custom tool, and an existing `environment`. All calls use the Go SDK's beta namespace.

**Part A: upload the log.** Open it with `logFile, err := os.Open("app.log")`, check `err`, add `defer logFile.Close()`, and pass the handle on: `file, err := client.Beta.Files.Upload(ctx, anthropic.BetaFileUploadParams{File: logFile})`. Check `err` a second time.

**Part B: create the session.** Four settings fit in one request:

```go
session, err := client.Beta.Sessions.New(ctx, anthropic.BetaSessionNewParams{
    Agent: anthropic.BetaSessionNewParamsAgentUnion{
        OfString: anthropic.String(agent.ID),
    },
    EnvironmentID: environment.ID,
    AsyncTools: anthropic.BetaManagedAgentsSessionAsyncToolsParamsUnion{
        OfEnabled: &anthropic.BetaManagedAgentsSessionAsyncToolsEnabledParams{},
    },
    Resources: []anthropic.BetaSessionNewParamsResourceUnion{{
        OfFile: &anthropic.BetaManagedAgentsFileResourceParams{
            FileID:    file.ID,
            MountPath: anthropic.String("/app.log"),
        },
    }},
})
if err != nil {
    panic(err)
}
```

They are the agent, the environment, async tools (enabled through the `OfEnabled` variant) and the mounted resources. In the `OfFile` entry, `FileID` points at the upload from Part A and `MountPath` places it at `/app.log`.

**Part C: respond to the tool.** A custom tool is executed by your program. When an `agent.custom_tool_use` event arrives, look at its `evaluated_permission` before acting. Confirm an `ask` and only then run the tool; skip a `deny` entirely, with no run and no reply. To return output from a call that ran, fill the `OfUserCustomToolResult` variant of `anthropic.BetaManagedAgentsEventParamsUnion`, place it in the `Events` slice of `anthropic.BetaSessionEventSendParams`, and pass those params and `session.ID` to `client.Beta.Sessions.Events.Send`.